Whose identity stands behind an administrative call to a Claude Console organization? If the credential is short-lived and acts as a particular person or service account, the program is using a token with the `org:admin` scope. If the credential is instead a secret kept in storage that belongs to the organization and to no individual, the program is using a Console Admin API key.